A campus radio station's playlist builder needs to know when the agent has really finished, and what to show the DJ along the way. For a Claude Managed Agents session with async tools, the Python reference client's handler returns True in two cases only: `session.status_terminated`, or a `session.status_idle` whose `stop_reason.type` isn't `requires_action`.

```python
elif event.type == "agent.message":
    for block in event.content:
        if block.type == "text":
            print(block.text)
elif event.type == "session.error":
    print(f"Session error: {event.error.message}")
elif event.type == "session.status_idle":
    if event.stop_details:
        print(f"Stopped early: {event.stop_details.type}")
    return event.stop_reason.type != "requires_action"
return event.type == "session.status_terminated"
```

A `session.error` is printed and reading continues, because the scripts through which the agent calls its tools can stay open. The DJ sees the `text` blocks of agent messages. When an idle carries `stop_details`, its `type` is reported as an early stop, such as a refusal.